Returning from two weeks of leave, an employment lawyer has to brief the general counsel on an open inquiry and has a handful of questions about where it stands. The internal-investigation skill in the employment-legal plugin of Anthropic's claude-for-legal repository has a mode for this: Mode 3, "Query the log." He can run `/employment-legal:investigation-query` or just ask a question phrased against the investigation, such as "what documents corroborate" or "what do we still need."

Claude is told to read the full log before answering. The mode covers five query types. Factual queries ask what someone said, conflict queries ask where accounts disagree, coverage queries ask what remains to be gathered, strength queries ask for the strongest evidence on each issue, and Upjohn queries ask whether Upjohn warnings have been documented.